**Setting a price per scanned browser extension**

A verified security company vets browser extensions for malicious behavior and needs a unit cost before publishing its rates. A typical week sends 30 million tokens of extension code to Claude Mythos 5 and gets 4 million tokens of findings back.

Claude Mythos 5 has a base price of $10 per million input tokens and $50 per million output tokens. The week therefore costs 30 × $10 = $300 for input and 4 × $50 = $200 for output, or $500 in total. Output is the smaller volume but costs five times as much per token.

The Batch API takes 50% off both input and output, which works out to $5 and $25 per million tokens. If the whole week's scans go through batch requests, the total falls to $250. Only organizations verified through Anthropic's verification programs can use Claude Mythos 5.